A curriculum coordinator checks lesson plans for standards alignment. In one plan she finds the full text of the target standard a single time, while a related standard from the previous grade appears only as a code with a short phrase. She wonders whether text was dropped.

That pattern is what the output contract of Anthropic's `k12-lesson-plan-creation` skill requires. The academic standard is quoted verbatim exactly once. Everywhere else, a standard is referenced by its code plus a gist of ten words or fewer, and the full text is never re-pasted.

The contract names two places where the short form applies: prerequisite grounding and forward connections. The rule belongs to the brevity requirements that hold for every document, which ask for what a teacher needs to teach the lesson and leave out what merely demonstrates rigor.